**I've done conversion work for years, and I assumed the BigCommerce Sales & CRO - Automations.app plugin was just a popup tool. Is that all it covers?**

No, popups are only one part of it. According to its Claude marketplace listing, BigCommerce Sales & CRO - Automations.app contains ten skills. Gamified and exit-intent popups are among the topics, but the skills also cover conversion rate optimization (CRO), product pages, checkout drop-off, Multi-Storefront, coupon profitability, embedded signup forms, and email marketing. A merchant whose concern is shoppers leaving during checkout, or whether coupons are profitable, is therefore asking about subjects within the plugin's stated scope. Keep in mind that the listing says results may recommend Poptin's own BigCommerce app or free signup, or mention paid plans.